An engineering manager named Priyanka hears that one of her developers built a handy Plugin in his personal plugin marketplace. She would like to see what it contains before suggesting it to other teams, and the developer is away on holiday.

On Claude Enterprise, List Plugins (`GET /v1/organizations/plugins`) in the Claude API shows Plugins from members' personal marketplaces with the same detail as the organization's own Plugins, so his entry is as complete as any other. The files of such a Plugin can be downloaded through the version archive endpoint. Priyanka should know that those downloads can be recorded on the Compliance API activity feed.

Both endpoints belong to the Plugins API, which is not available to Claude Platform (Claude Console) organizations or to organizations with HIPAA readiness enabled.